**Budgeting for a late move to the longer cache**

Expect to pay for the whole prompt once, at the 1-hour write price, when a conversation already cached for 5 minutes gets its first new turn at the longer duration. Anthropic saw this all 55 times on October 21, 2026, across Claude Fable 5.1, Claude Opus 5.5, Claude Sonnet 5.5 and Claude Haiku 5.5 on the Messages API; the request after it then read the full prompt all 36 times. Resending the conversation unchanged at 1 hour did not help: it read the short-lived entries, which were gone 8 minutes on. This one-time rewrite is the cost of raising the prompt cache duration mid-conversation.